**Why Files and Skills response shapes change after an SDK upgrade**

Code that parses beta-shaped Files API or Skills responses may see different shapes after moving to Python SDK 1.2.0, TypeScript SDK 0.122.0, Go SDK 1.68.0, Java SDK 2.59.0, Ruby SDK 1.67.0, or C# SDK 12.44.0. The beta shapes go to requests carrying the `files-api-2025-04-14` or `skills-2025-10-02` header, and they continue to do so. These SDK versions stopped adding those headers in two namespaces, whose results now match `client.files` and `client.skills`. The affected namespaces are `client.beta.files` and `client.beta.skills`.